**I heard Syracuse University got a Claude Code spending fix from Anthropic very quickly. Is that right?**

That matches what Jeff Rubin, Syracuse University's Chief Digital Officer, reported. His team told Anthropic it needed help with Claude Code quotas at enterprise scale, because at the time there was no way to set individual spending limits. Rubin said that within a week the university was in a beta program, and that Syracuse implemented it immediately. He offered this as his example of the difference between being treated as a partner and being treated as a customer.